**Short version, please: what makes Claude's task budget countdown drop on a given call?**

Two things. One is whatever Claude generates during that request: thinking, tool calls and text. The other is content Claude has not seen before, such as a tool result your client just appended. Messages resent from earlier requests in the same agentic loop are not deducted again.

For instance, a request that adds a 2,800-token tool result and draws 4,000 tokens of thinking plus a tool call costs 6,800 tokens, however long the resent history is. Only the model can see the countdown, and the response `usage` object has no `task_budget` information. The feature is in beta (header `task-budgets-2026-03-13`) on supported models such as `claude-opus-5-6`.